**Images from MCP tool results: who is this feature for, and is it generally available?**

It is in beta, as announced in Anthropic's Claude changelog on December 18, 2026. The feature is for developers who connect to remote Model Context Protocol (MCP) servers directly from the Messages API, and the changelog lists the account type as API. For those developers, the MCP connector passes Claude the actual image when a tool on a remote MCP server includes one in its result. The beta is something a developer turns on, by sending `mcp-client-2026-11-21` as the only MCP beta header.